Subscribers to an interactive-fiction app have grown attached to the narrative voice of one Claude model, and they are asking the developer why it can't stay forever and whether it is being deleted. She wants to post an accurate reply.

Anthropic currently deprecates and retires models to ensure capacity for new model releases, and it names the downsides. Users who value a specific model must migrate to new versions. Researchers lose access for ongoing and comparative studies. Retirement also introduces safety- and model welfare-related risks.

On deletion, Anthropic has committed to long-term preservation of model weights, along with other measures described in its Commitments on Model Deprecation and Preservation. It hopes to make past models publicly available again at some point. That is a hope and not a schedule, and requests to a retired model fail in the meantime, so the app still has to move to an active model before the retirement date.